A partnerships manager's first search returns 140 companies, far too many to work through. After tightening the criteria, she is left with three. The Common Room plugin's prospect skill gives Claude a rule for both cases.

With 50 or more results, Claude is to summarize them and suggest a filter to narrow by. With fewer than 5, it is to name the criterion to relax. Her 140 results fall under the first rule and her three under the second. The skill also says to apply each follow-up as a change to the current filter, not as a new search. If she adds a region to a list already limited by industry and size, the region is added to that filter and the earlier limits stay.